Whether users of Claude for Excel, PowerPoint, Word or Outlook sign in to a remote MCP server with OAuth can be left to a default on third-party platform deployments. A server entry in `mcp_servers` that includes `headers` gets no OAuth sign-in by default, and one without them gets it. The optional field behind this is `discover`, which falls back to `false` in the first case and `true` in the second. Here it resolves to `false`:

```json
{
  "url": "https://tools.example.com/mcp",
  "label": "Internal tools",
  "headers": { "X-Api-Key": "sk-tools-xxxxx" }
}
```